When the Anthropic TypeScript SDK refuses to send a long non-streaming request, an error branch written for `Anthropic.APIError` does not run. The refusal is a failure of the SDK itself, and it is thrown as a plain `AnthropicError`, which is the parent class of `APIError` and not one of its subclasses. The same branch does run for failed connections and for 4xx and 5xx responses from the Claude API. It also runs for cancellations made by your own code, since `APIUserAbortError` satisfies an `APIError` check.